**Q: In a Managed Agents setup, who is on the hook for locking down the machine my agent's commands run on?**

That depends on where the tools run. Claude Managed Agents (beta) offers two places for the sandbox, the isolated space where an agent's tools execute. With a cloud environment, Anthropic secures the sandbox. With a self-hosted sandbox, the job is yours, and it covers both isolation and hardening.

Pick the cloud environment by default. Self-hosting is the recommended choice only when the agent's tools must run on infrastructure you control. If nothing forces that, the cloud option leaves sandbox security with Anthropic.